Repeating a query against the contextual vector store in the Claude Cookbook's September 13, 2024 contextual retrieval guide triggers no second embedding call, since query vectors are remembered in a dictionary:

```python
if query in self.query_cache:
    query_embedding = self.query_cache[query]
else:
    query_embedding = self.voyage_client.embed([query], model="voyage-2").embeddings[0]
    self.query_cache[query] = query_embedding
```

Ranking then uses `np.dot(self.embeddings, query_embedding)` and `np.argsort(similarities)[::-1][:k]`, and each hit is a dictionary with `metadata` and `similarity` keys. Twenty hits are returned by default, and querying before any data is loaded fails with `ValueError`. All of this sits in the Python method `ContextualVectorDB.search`.